**claude.ai connectors in self-hosted sessions**

Connector tools are the claude.ai connectors, such as GitHub, Slack, and Linear. In a Claude Code self-hosted environment, which runs cloud sessions on runners you deploy inside your network, Anthropic calls these tools from its own infrastructure and not from your runner. When Claude uses a connector during a self-hosted session, the traffic goes through `api.anthropic.com`, so it does not originate inside your network boundary. This is a known limitation of self-hosted environments, which are in public beta on Team and Enterprise plans.